A key ARN is the one KMS key identifier that **Test setup** accepts in a bucket's default encryption setting. The rule applies to Amazon S3 buckets used for customer-owned storage, a feature of Enterprise Frontier Safeguards (beta), and you meet it directly when you create the bucket with your own tooling. Three other identifiers make this Claude Console test fail: an alias name, an alias ARN, and a bare key ID. The supplied CloudFormation or Terraform setup file already names the key by its key ARN.